**`external_keys.create()` in the Claude Admin API (Python SDK)**

`external_keys.create()`, found under `client.beta.organization`, registers a customer-managed encryption key (CMEK) with an Anthropic organization. For a key held in AWS, the call takes a `display_name` label, a `geo` value and a `provider_config` dictionary whose `type` is `"aws"` and whose `kms_arn` identifies the key. The returned object has an `id` that later calls use. This form of the call does not apply on Claude Platform on AWS, which uses a different client.

```python
key = client.beta.organization.external_keys.create(
    display_name="prod-key", geo="us",
    provider_config={"type": "aws", "kms_arn": "arn:aws:kms:..."},
)
```